**Q: In Claude Managed Agents, I set `auto` on a custom tool whose description is just "Handles tickets." Does the wording matter for permissions?**

Yes. When a custom tool's `permission_policy` is `auto`, the policy relies on the tool's name and description. A custom tool is executed by your application, and a phrase like "Handles tickets" doesn't say whether a call reads a ticket, edits it or closes it.

Write the description so that it states what the tool changes. For example, a tool named `close_ticket` could be described as "Closes the support ticket with the given ID and sends the customer a closing email." Your client then reads the decision from `evaluated_permission` on the `agent.custom_tool_use` event, which can be `ask` under `auto` too.